Your team investigates and replies, but it never closes the investigation itself: under Enterprise Frontier Safeguards (beta), closing is Anthropic's step. The exchange begins when Anthropic writes a JSON file to `review-cases/<id>.json` (the Amazon S3 path) in your Case bucket. Each message that Anthropic holds a copy of also gets a Transcript file, so some messages may have none. Your answer goes into the same bucket as a response file under `review-responses/`. The request at the center of this exchange is called a Safety Case.